To show agentic coding at work inside young companies, Anthropic interviewed three Y Combinator startups, each from a different batch. One was HumanLayer (F24), which built its entire platform with Claude Code. Another was Ambral (W25), working on AI-powered account management, and the third was Vulcan Technologies (S25), focused on regulatory complexity. Their stories appeared on November 17, 2025 under the title "How three YC startups built their companies with Claude Code."